**Q: We're a regulated company. I assumed Anthropic's AI-native SDLC playbook would say a longer security review queue is an acceptable price for agent-written code. Does it?**

No, it rejects that outcome. The playbook, Anthropic's guide to reworking the software development lifecycle (SDLC) around AI, picks security as its example of a bottleneck. Security teams are sized for human output, so when agents multiply the amount of code produced, one of two things happens: the review queue builds up, or code ships under-reviewed. The playbook says a regulated organization can't accept either result. Its conclusion is that the organization's security and policy checks have to keep pace with the agents.